**Catalog of signals: what email setup on self-hosted Claude Managed Agents tells you, and where it stays silent**

Connecting a self-hosted Claude Managed Agents server to SMTP for risk detection alerts involves several steps. Some report their outcome and one doesn't.

**A loud failure: duplicate `console` sections.** Alert emails link to `console.url`, for example `https://cma.example.com`. Pasting a new `console:` section into a settings file that already has one stops the server from starting. Put `url` in the section that exists.

**A silent failure: duplicate `server` blocks.** On Kubernetes, the mail settings go under `config` in the existing `server` block. If you write a second block with that name, Helm discards all but the last and prints nothing about it.

**A one-word success: `patched`.** To store the SMTP password on Kubernetes, run `IFS= read -rs SMTP_PASSWORD` alone and type the password, which keeps it out of shell history. Then run:

```bash
[ -n "$SMTP_PASSWORD" ] && printf '{"data":{"CMA_MAIL__PASSWORD":"%s"}}' "$(printf %s "$SMTP_PASSWORD" | base64 | tr -d '\n')" \
 | kubectl -n cma-server patch secret cma-server-keys --type merge --patch-file /dev/stdin
unset SMTP_PASSWORD
```

Seeing `patched` means it worked, and the Secret's other keys survive. Use the name in `server.secretName` if set, or the earlier names with `earlierNames: true`.

**A verdict from the SMTP server.** `cma-server check-mail -config /etc/cma-server/config.yaml -to user@example.com` reports whether a test email was accepted. Run it for each recipient's address.

**A log line.** After the restart, `risk detection digest email: on` in the startup log confirms that the servers use the mail settings.